**A focused `Button` in a Claude Code mod**

A `Button` element in a Claude Code mod's pane draws in inverse video while it has the keyboard focus. The pane is a sidebar beside the transcript in a wide fullscreen terminal, or a framed region above the prompt otherwise. The user moves the focus between controls with Tab. In a pane holding the three buttons `Save`, `n: Next` and `Skip`, pressing Tab twice left the second one, `n: Next`, drawn in inverse video.